**Q: We're an old shop and still on Subversion. If I run the code-modernization plugin's modernize-assess command and it turns up credentials, where does it put them? A .gitignore wouldn't help us, would it?**

It wouldn't, and the command accounts for that: a `.gitignore` protects nothing under another version control system. Claude is told to check for `.svn`, `.hg` and `CVS` as well as for git. When there is no git repo, it refuses `--show-secrets`, the flag that would add raw credential values to the inventory. It also writes the inventory file, `SECRETS.local.md`, to `~/.modernize/$system/`, where `$system` is the name of the system being assessed. The command requires Claude to tell you where the file went and why.